Parameters such as `scope`, `state` and `redirect_uri` do not go on the browser's trip to the approval page in the Claude Platform OAuth beta. The app has already sent them to the pushed authorization request (PAR) endpoint, which answers with status 201 and two fields. One field is `expires_in`. The other, `request_uri`, joins `client_id` as the only two parameters sent to `https://auth.claude.com/oauth/authorize`.